An admin for a property-management chatbot wanted the readable review material kept apart from the encrypted data, so she picked two different buckets in the workspace settings. The save went through, yet the second bucket stays empty.

The workspace uses Enterprise Frontier Safeguards (EFS, in beta), which has two storage settings. **Sealed Safety Data storage** holds prompts, responses, and model reasoning encrypted in Anthropic's format. **Safety Case and Transcript storage** is where Anthropic sends Safety Cases and Transcripts (readable copies of a prompt and response) for the team to read.

When a workspace uses both settings, the same bucket should be selected for each. A different bucket might not receive Transcripts and Safety Cases, and a successful save doesn't show that delivery will work. The admin should set both to one bucket and plan future workspaces the same way.